A patent-search startup has an agent job that may run for hours, and early signs suggest it is skipping foreign filings. The engineer wants the agent's plan now so that she can fix the prompt.

That plan is a dynamic workflow in Claude Managed Agents (beta), written by the agent and readable only by asking the agent to print it. It can't be obtained when:

- no run has happened yet
- a run is still open
- the session is archived
- the agent no longer has it
- the printed phase names don't match `workflow_run.created`

An open run is normally worth waiting for, unless it is paused, its state is unclear, or it could take hours. Hers could, so she works from the run's events and threads: the phases, each thread's first input, and the `system` of workflow-defined agents. She notes that her change is an inference from those, not from the workflow.